**What to inspect when Claude Code has worked without supervision**

A repository that Claude Code creates with `git init` or `git clone` during a sandboxed session on Linux or WSL2 falls outside the list of denied writes, which was fixed at startup. That is why new files and directories need a look once an unattended run ends on those two platforms. On every platform, including macOS, the locations you granted write access to also need inspection. Both checks belong to running Claude Code under the sandbox runtime, the `@anthropic-ai/sandbox-runtime` package, which is in beta as a research preview.